Anthropic's Claude product overview page has sample tasks for feedback and marketing work, shown on "Opus High." In two of them Claude reads customer or survey feedback from Slack and Gmail, groups it into themes with counts, and writes a digest or readout in Microsoft Word. In a third, Claude opens Brand-guidelines.pdf from Google Drive before designing anything, then delivers a proof sheet of three 4:5 social posts: a stat, a headline and a trend.